Every attempt by a ski resort's developer to adjust Claude in Slack through Terraform is refused, including a small switch to turn it off in the lift-operations channel. He wanted it off only as preparation for taking the channel away at the end of the season.

If a restricted compliance configuration applies, such as zero data retention, this behavior is expected. Under one, the Claude Tag API (beta, Claude Enterprise organizations only) refuses three kinds of request from an apply:

- Setting up a channel
- Attaching a Bundle
- Changing a setting

Removal is treated differently. The API removes the channel even while Claude is on in it. The usual preparation of applying `enabled = false` is itself a setting change, so skip it and leave `enabled` alone. Go ahead with destroying the `anthropic_beta_claude_tag_slack_channel` resource, knowing that its sessions and memory are removed permanently.